If someone in a Zoom meeting requests transcription, the host is the one notified. In the Windows Meeting SDK that notification is `onRequestForLiveTranscriptReceived(unsigned int requester_id, bool bAnonymous)`. A separate notification covers changes in the request status: `onRequestLiveTranscriptionStatusChange(bool bEnabled)`. The captions guide in the Zoom plugin for Claude, part of Anthropic's knowledge-work-plugins repository, declares both as overrides of the caption event interface `IClosedCaptionControllerEvent`.